A developer at a language-tutoring startup wants students and tutors to see each other inside the browser, and she is unsure which calls come first. The session join pattern example in the Zoom plugin's video-sdk skill, a partner-built plugin in the anthropics/knowledge-work-plugins GitHub repository, gives the order for the Zoom Video SDK on the web as `createClient() → init() → join() → getMediaStream()`.

Each step depends on the one before it. The client is created, then initialized with a language, an asset location and options, then joined to a session with a topic, a JWT generated server-side and a display name. Only then is the media stream obtained.

```javascript
const client = ZoomVideo.createClient();
await client.init('en-US', 'Global', { patchJsMedia: true });
await client.join('topic', 'JWT', 'User');
stream = client.getMediaStream();
```

The values `'topic'`, `'JWT'` and `'User'` are placeholders.